Eduardo Ivanov, an apprentice electrician, got a helpful diagram from Claude early in a long chat. He looked for it in a side panel and found nothing, and later in the conversation the diagram had changed. This is how Anthropic describes Claude's interactive charts, diagrams and visualizations, announced in beta on March 12, 2026. They appear in-line in the conversation and are not placed in a side panel. They are also temporary: they change or disappear as the conversation evolves. Claude builds them to help a user understand the topic under discussion. For permanent work meant to be shared or downloaded, Claude's conversations offer artifacts, which are tools and documents Claude creates as more polished output.